Hana leads mobile work for a music lessons startup. The video meeting feature sets itself up properly on Android, but on iPhones the setup step goes wrong. She notices that a teammate filled in every setup option he could find in a sample project.

Her app uses the Zoom Meeting SDK for React Native. For iOS-specific initialization issues, the React Native troubleshooting guide in the Zoom plugin, part of Anthropic's knowledge-work-plugins repository, points to three optional fields:

- `bundleResPath`
- `appGroupId`
- `replaykitBundleIdentifier`

According to the guide, these fields should be used only when needed, and they must be correctly configured. Hana reviews the three in turn. She removes any field that the app does not need, and for each one that stays she confirms that its value is configured correctly.